**Q: Project ID or project number in the URL for Google data controls updates?**

Use the project number. In the Claude API beta endpoint Update Google-Managed Project Data Controls, the `project_number` path parameter is a string that holds the Google Cloud project's number, such as `123456789012`. The project ID is not what belongs there. For that example number, the request line is:

```
POST /v1/organizations/providers/google/projects/123456789012/data_controls
```

The number identifies the project whose encryption key and storage bucket settings for Claude on Google Cloud's Agent Platform you are changing, and your organization must have proved that it owns that project.